The 10-second expiry window recommended in the Zoom plugin's Meeting SDK authorization reference applies to the JWT (JSON Web Token) signature that authenticates a user joining a meeting. It is set through `exp`, the expiration timestamp:

```javascript
const exp = Math.floor(Date.now() / 1000) + 10;   // 10 seconds from now
```

The reference considers so brief a window sufficient because the token is generated just before the user joins the meeting.